**Tools for impressions, mentions and share of voice**

Impressions, mentions and share of voice each get two tools, a history and an overview, in one plugin for Claude. Impressions have `brand-radar-impressions-history` and `brand-radar-impressions-overview`. Mentions have `brand-radar-mentions-history` and `brand-radar-mentions-overview`. Share of voice, abbreviated `sov`, has `brand-radar-sov-history` and `brand-radar-sov-overview`. Alongside those pairs sit `brand-radar-ai-responses`, `brand-radar-cited-domains` and `brand-radar-cited-pages`. Together they are the Brand Radar tools listed for the Ahrefs plugin in the Claude marketplace.